A senior developer keeps seeing agents settle on a plan early and build on guesses that turn out to be wrong. He asks whether any company has a named step for making the agent challenge itself before it writes code. Garner Health does. Evan Magnussen, the healthcare technology company's platform engineering manager, calls that step "antagonistic research." It is the stage of Garner's standardized software development lifecycle in which the Claude Code agent pressure-tests its own assumptions. In the order given by Anthropic's August 7, 2026 article "Running auto mode in production," it comes after the agent has explored the available context and committed context files to the repository, and before the agent moves on to implementation. The lifecycle runs as a plugin of standardized skills.